Two models that are both described as running "at default" can be working at different effort levels. Anthropic's internal defect-search benchmark, run on Claude Managed Agents, shows this: Claude Haiku 5.5 worked at `medium` and Claude Sonnet 5.5 worked at `high`, each because that was its model's default. A comparison of the two in those runs therefore varies the effort level along with the model, since default effort is model-specific.